**How do I reuse a container between calls, and how many skills fit?**

Use the optional `container` parameter of the beta Messages API (`POST /v1/messages`), which identifies a container for reuse across requests. It comes in two forms. The first is a plain string:

```json
{"container": "<container id>"}
```

The second is an object:

```json
{"container": {"id": "<container id>"}}
```

The object form has two optional fields. `id` is the container id, and `skills` is a list of skills to load in the container. That list holds at most 20 items. Because `skills` is a field of the object, choose the object form whenever the request needs to load skills.